**Q: I assumed sec-default locks the AWS, Google and Azure env vars at all times. True?**

Not at all times. Claude Code's sec-default mod pins a cloud's own variables against a user-installed plugin's writes only while one of that cloud's provider switches is on or cannot be read. The home variables through which that cloud's sign-in is found are part of this conditional pin, which is handled in `hooks/policy/cloud-variables.ts`. A similar condition governs the home variables an Anthropic profile is found by: they are pinned only while `ANTHROPIC_BASE_URL` is set or cannot be read. In both cases an unreadable value keeps the pin on.